The zero data retention (ZDR) step of user profile setup on the Claude API can begin before the other steps are finished. It applies to organizations that offer ZDR in promptable offerings on certain models to end customers, who use Claude through the organization's product. The step consists of accepting terms, checking eligibility and splitting traffic into workspaces. The other steps are creating user profiles, sending their IDs on requests, and checking that requests carry them.